A small game studio depends on an old in-house MCP server for its asset database. Diego, the build engineer, suspects that the server copes badly with the way Claude Code now opens connections, and he wants the older greeting back while he investigates.

Setting the environment variable `MCP_SDK_GENERATION` to `v1` selects Claude Code's compatibility mode, which keeps MCP servers on the earlier handshake.

```bash
export MCP_SDK_GENERATION="v1"
claude
```

Diego should weigh the costs first. The value affects every MCP server, not only the asset database. Under `v1` there are no MCP tasks, and MCP OAuth sign-in checks are weaker. Claude Code reads the value once per process, so changing it while a session is running does nothing for that session. He has to relaunch `claude` both to switch it on and to switch it back off.